**Decision Guide: Is MGT Quoting the Right Tool for the Task?**

MGT Quoting is listed as a plugin in the Claude marketplace. The questions below sort the tasks it handles from those it leaves alone.

**Are you a licensed insurance professional?** The plugin is for licensed insurance professionals only. Its purpose is to let licensed agents quote MGT small-business commercial insurance from inside Claude.

**Do you want to prepare a quote?** This is the plugin's job. Its eight tools are `appetite_check`, `create_quote`, `edit_quote`, `get_product_create_schema`, `get_quote_schema_catalog`, `get_quoting_plan`, `resolve_business_classification`, and `validate_quote`.

**Do you want to bind coverage or collect payment?** Claude does neither with this plugin. Binding, the act of putting coverage into force, falls outside what Claude does here, and so does taking payment.

**Do you need a result that is past underwriting?** A quote from the plugin is not that. Every quote stays subject to MGT underwriting review, which is the insurer's own evaluation of the risk.

**Are you looking for insurance advice?** The listing states it directly: "Quoting output is not insurance advice."

**Will you need the quote outside Claude?** Quotes made with the plugin are saved to your MGT agency account. Because they are stored there, you can pick them up in the MGT agent portal after the conversation.